An event-ticketing company built a venue-research agent for staff and may later open it to promoters who pay for the service. Before adding safeguards, the developer needs to know whether the company qualifies.

Enterprise Frontier Safeguards (EFS) on Claude Models on Google Cloud (Anthropic managed) is in beta. It is available under the company's agreement with Anthropic, such as the Internal use only terms, the Commercial Terms of Service and the Service Specific Terms. Only eligible organizations can get it, so an unapproved one applies first.

Three limits apply. EFS is for internal use only unless Anthropic approves offering it to customers, which affects the promoter plan. An organization with HIPAA readiness turned on can't get it. It also can't be combined with some Anthropic access programs, though the Cyber Verification Program is compatible. The company should tell its account team or Anthropic support which programs it uses.